# How to gate a CI build on Claude Code plugin evals

`claude plugin eval` (Claude Code v2.1.269 or later) runs a plugin against its eval suite, a set of prompts with pass/fail graders. These steps turn the suite into a CI check.

**1. Prepare the runner.** Install Claude Code on it and place credentials in the environment, for example `ANTHROPIC_API_KEY` or the variables of your cloud provider. Eval runs and judge graders are real model calls made with those credentials, and they count against your plan's usage or API bill.

**2. Have a suite ready.** `claude plugin eval init` asks questions about your plugin and writes the cases, which requires a terminal. A CI job that has to create a case should request the blank template instead:

```bash
claude plugin eval init --bare <name>
```

**3. Run the suite.**

```bash
claude plugin eval . \
  --trust-plugin \
  --json results.json \
  --threshold 0.8 \
  --model claude-sonnet-5 \
  --judge-model claude-haiku-4-5 \
  --no-publish \
  --max-cost-usd 20
```

The command skips the trust prompt, fixes the model under test and the judge model, leaves the HTML report local, and puts a ceiling on estimated cost.

**4. Understand the trust flag.** `--trust-plugin` is off unless you pass it. Without it, a job whose checkout directory Claude Code does not already trust needs the first-run trust prompt, and a run that has no way to ask is refused with exit code 1. Use the flag only for a plugin whose code and suite you would be willing to run yourself.

**5. Use the outputs.** Archive `results.json` and let the command's exit code fail the build.